**Sending a single prompt, with instructions, from a Claude Code mod**

To have a model answer one prompt, a Claude Code mod supplies two values: which model to use and the text of the user message. These go in the `model` and `prompt` fields. If the model should take on a role or follow an output format, those instructions go in `system`, an optional field that Claude Code uses as the system prompt. Options like `effort`, `timeoutMs` and `maxTokens` can sit in the same object. The mods API method that accepts this object is `$.model.complete`, reached through the `$` argument of a JavaScript hook.

```javascript
const r = await $.model.complete({ model: 'haiku', prompt: e.args })
```